# Troubleshooting: a dynamic workflow does not launch from the Python Agent SDK

**Symptom.** You call `query()` from the Claude Agent SDK for Python and expect a dynamic workflow (a JavaScript orchestration script that the Claude Code runtime executes in the background), but no workflow starts.

**Check the SDK version.** Dynamic workflows require Claude Code v2.1.154+. A compatible CLI ships inside `claude-agent-sdk` 0.2.90 and later. This check parses the version string into integers and compares it with that floor:

```python
import re
import claude_agent_sdk

version_match = re.match(r"(\d+)\.(\d+)\.(\d+)", claude_agent_sdk.__version__)
sdk_version = tuple(int(g) for g in version_match.groups()) if version_match else (0, 0, 0)
assert sdk_version >= (0, 2, 90), (
    f"claude-agent-sdk {claude_agent_sdk.__version__} is too old for dynamic workflows"
)
```

When the assertion fails, run `pip install -U "claude-agent-sdk>=0.2.90"` again. In a notebook, restart the kernel afterward, since a kernel that already imported the older version does not pick up the new one until then.

**Check the allowlist.** `Workflow` is the tool that Claude calls to start a workflow. Confirm that it appears in `allowed_tools`; the SDK auto-approves whatever is on that list.

**Check the prompt.** Claude (for example `claude-sonnet-5-5`) reads a direct request such as "use a workflow to…" as an opt-in to orchestration-as-a-script instead of turn-by-turn work. Make sure the prompt says so explicitly. The keyword trigger and the `/effort ultracode` mode are additions of the interactive Claude Code CLI; from the SDK, a plainly worded request is sufficient.

**Check access.** The feature is available on all paid plans, with Anthropic API access, and on Amazon Bedrock, Google Cloud's Agent Platform, and Microsoft Foundry.